Budget is tight for a small research group, and its leader asks what keeps an unattended proof attempt from planning round after round when nearly all its helpers come back empty.

The FLOOR rule of `/math-proof:siege`, in the math-proof Claude Code plugin, covers this case. The bookkeeping script prints a FLOOR number with its WAVE verdict. Once a round's wave of workers has ended after its one re-run, Claude adds answered and partial from the last TOTAL line, the one over all the wave's stems. If the sum is smaller than FLOOR, the run stops and reports, because something systematic is wrong and continuing would only spend judge steps on nothing. If that line's n is smaller than the wave, `answers` is first run on all stems. Screening verdicts do not count against the floor, and the extra-query and commit waves have no floor.